**Q: I understand the Files API, skills, and the browser use tool separately, but what would one agent using all of them on the Claude Platform look like?**

Anthropic illustrated this with a hypothetical claims agent that works in four steps:

1. It reads the intake document from the Files API, the storage for documents an agent reads and writes.
2. It follows a skill, a folder of instructions, scripts, and templates, that encodes the team's filing procedure.
3. It completes the submission in an insurer's web portal with the browser use tool.
4. It saves the confirmation back as a file.

Code execution and web search, which were already generally available when Anthropic gave this example, fit into the same loop.